**Q: Surely the requirements and design play in Anthropic's AI-native SDLC playbook needs an engineer running it and a product owner drafting the spec?**

A: Neither is the case. The infrastructure that the playbook lists is a product owner with Claude access, and it adds, "No engineering skill is required." Claude produces the spec, and the product owner reviews it but doesn't write it. The play does have prerequisites: an intent.md file, which is the proto-spec from the planning stage, and the organization's brand, security, compliance and UX policies written as skills that guide Claude.